**Q: Now that Claude Managed Agents loads skills from a mounted GitHub repo, is there any reason left to use the Skills API?**

Yes, three of them. Repository skills, found in a repo's root `.claude/skills/` directory, arrive with that repository and follow the ref you checked out. Choose the Skills API instead when the skill:

- is an organization-wide asset spanning repositories,
- needs versioning of its own, independent of any codebase, or
- has to be available in sessions that mount no repository at all.

You attach such a skill on the agent, with your skill's ID in place of the ellipsis:

```python
skills=[{"type": "custom", "skill_id": ...}]
```

Both kinds can share one session under the `managed-agents-2026-04-01` beta, though repository skills are discovered only on Anthropic-hosted (`anthropic_cloud`) environments.